The token maximums of an MCP tunnel in Claude Enterprise are 20 connect tokens and 20 setup tokens. Connect tokens let tunnel clients connect and receive requests, while setup tokens let the setup component add, view, and revoke the tunnel's certificate authorities. A token of either type counts toward its maximum until it is revoked, even after it has expired.